**Q: Beginner here. People keep saying "agent runtime." What is it, and what else has to be set up around it?**

In the agent playbook from Anthropic's forward deployed engineering (FDE) team, the agent runtime is the sandboxed environment where the agent runs and its tools execute. Its design must account for three concerns: isolation, credential handling, and network access. Around the runtime sits supporting infrastructure, which must cover container lifecycle management, session state storage, and observability. The team says that investing time in these components early will reduce the time spent on production setup later. For sandboxing options, the playbook refers readers to "Securely deploying AI agents."